**Why one extra argument breaks an MCP policy match in Claude Code**

Suppose a stdio MCP server is configured to run `npx -y @modelcontextprotocol/server-filesystem . --flag`, while the policy entry lists `["npx", "-y", "@modelcontextprotocol/server-filesystem", "."]`. Claude Code treats these as different, because the trailing `--flag` isn't in the entry. Leaving out `-y` from the server's command would also produce a mismatch. This comes from how `serverCommand` entries work in the `allowedMcpServers` and `deniedMcpServers` lists: the comparison is exact, covering each argument in its position.